**Q: We turned on inference hooks last week. So uploaded files are now being screened at upload, before Claude stores them?**

Only if file checks have been enabled, because they are off by default. Turning on inference hooks doesn't by itself mean files are screened at the moment of upload.

The capability does exist on Enterprise plans: the server your organization hosts for inference hooks, the one that answers allow or deny on prompts, can also check files that users upload to Claude before those files are stored. Owners and Primary Owners manage inference hooks, so ask one of them whether file checks are on for your organization.